**The Overlooked Middle Layer: Why LaunchNotes Built Graph**

LaunchNotes, a software company featured in an Anthropic customer case study, built a product called Graph for engineering managers. Its reasoning starts with a change in how engineering organizations are staffed. After a wave of downsizing, many managers found themselves overseeing significantly larger teams. Jake Brereton, COO at LaunchNotes, attributed this to a macroeconomic environment that forced companies to tighten their belts, with a particular impact on middle management in product engineering. "Many engineering managers who previously oversaw teams of five now manage fifteen, yet still need to deliver the same quality of leadership and results," he said.

Brereton also argued that existing tools serve the levels above and below these managers. In his account, most engineering tools target one of two groups: VPs and CTOs, who get analytics dashboards, or individual contributors, who get coding assistance. The middle management layer, which keeps engineering teams aligned and productive, "has been overlooked." He said that LaunchNotes is heading toward that layer, "with Claude in Amazon Bedrock as our backbone."

Graph is the company's developer productivity solution for engineering teams. It draws data from GitHub, Jira, and Linear and combines that data with Claude's analysis, so that research and development (R&D) teams can understand the context behind their development metrics.

Tyler Davis, CEO at LaunchNotes, framed the purpose of the product as preventive. "Our goal is to help engineering managers anticipate and prevent problems before they escalate," he said. He added that "Graph transforms hours of manual analysis into instant insights."